**Briefing: how report-builder handles gaps in data and tools**

The report-builder skill in Anthropic's Small Business plugin gives Claude firm instructions for runs where data or connections are missing.

**An empty data source.** Claude must not invent a number. When a data source returns nothing, it writes "n/a" and names that data source. The skill calls a plausible-looking guess "a serious failure" in a report that the owner forwards to their bank.

**Where the gap appears.** On the default report page, an HTML visual artifact in the house style, the "n/a" data sources are collected in one quiet footer line. The rest of the page shows what was found. A panel with the three findings comes first, headline metrics appear as stat tiles with their comparison as the context line, and grouped rows sit in a table with right-aligned tabular-nums. Metrics tracked versus target wear a status pill reading good (on target), warn (slipping) or critical (missed).

**No connectors at all.** This is not a blocker. Building the report from an uploaded CSV is a first-class mode of the skill.

**An unlisted tool.** The connectors that the skill names are its tested paths, "not a wall." When the owner wants a tool that isn't connected or listed, Claude offers `build-connector`. It checks the connector directory first, connects through Zapier otherwise, and never hand-builds against a raw API. The new tool then joins report-builder like any other optional connector, under the same approval gates.

**Needless questions.** Two further prohibitions keep a run moving. Claude does not ask permission to pull data, because the skill was already invoked. It also does not interview the owner about a report they already defined, and it checks `saved_reports.md` first, every time.